**From a fresh environment to a running test**

Mei's pipeline now creates a new Claude Code self-hosted environment (public beta on Team and Enterprise plans) and holds its ID and secret in `$ENVIRONMENT_ID` and `$ENVIRONMENT_SECRET`. She still has to connect a runner and read Claude's replies from her end-to-end test script. Four steps on the CI host do it:

1. Export `E2E_REPLY_DIR` and install the capture hook, a Stop hook in the runner host's `~/.claude/` that appends each turn's final reply to `$E2E_REPLY_DIR/<session_id>.txt`.
2. Start a runner with `SELF_HOSTED_RUNNER_ENVIRONMENT_SECRET=$ENVIRONMENT_SECRET` and `--lock-to-account <email>`, using the address that `claude -p` is signed in with.
3. Export `CLAUDE_TEST_ENVIRONMENT_ID` with the value of `$ENVIRONMENT_ID`.
4. Run the test script, which creates a session, sends a follow-up and checks both replies.

```bash
export CLAUDE_TEST_ENVIRONMENT_ID="$ENVIRONMENT_ID"
```